The pod security level `restricted`, at version `latest`, is what self-hosted Claude Managed Agents namespaces are labeled to enforce on Kubernetes. The two labels are `pod-security.kubernetes.io/enforce=restricted` and `pod-security.kubernetes.io/enforce-version=latest`, applied right after a namespace is created. For the sandboxes' namespace, the commands are:

```bash
kubectl create namespace cma
kubectl label namespace cma pod-security.kubernetes.io/enforce=restricted pod-security.kubernetes.io/enforce-version=latest
```

The server's namespace is prepared the same way, with `cma-server` in place of `cma`.